Which value can go in `model` for an agent that operates a browser or desktop from Anthropic's Python or TypeScript SDK? One Haiku model qualifies, `claude-haiku-5-5`. Sonnet has three: `claude-sonnet-5`, `claude-sonnet-5-5`, and `claude-sonnet-5-6`. Opus has four: `claude-opus-4-8`, `claude-opus-5`, `claude-opus-5-5`, and `claude-opus-5-6`. Mythos contributes `claude-mythos-5`, `claude-mythos-5-1`, and `claude-mythos-5-2`, and Fable contributes `claude-fable-5`, `claude-fable-5-1`, and `claude-fable-5-2`. Together these make up the models supported by the beta browser and computer toolsets.